Daniel manages support at a bicycle retailer and is sketching a feature with his developer. A shopper shares a browser, and a staff member watches. He asks how Zoom tells the two people apart.

The Zoom Cobrowse SDK does it through one number in each person's JWT (JSON Web Token), the signed token used for authentication. The claim is called `role_type`. The Cobrowse authorization reference in the partner-built Zoom plugin, in Anthropic's knowledge-work-plugins repository, defines two role types:

| Role | Value | Who it is |
|---|---|---|
| Customer | 1 | The user sharing their browser |
| Agent | 2 | The support staff viewing the session |

In Daniel's shop, the shopper is the Customer and receives a token with `role_type: 1`. The staff member is the Agent and receives a token with `role_type: 2`. Both people need a JWT, and the reference says to generate each one on the server.